Three product teams at a fitness-equipment maker use Claude in three different places: a workout planner, a manual-search tool and a warranty chatbot. A staff engineer has been handed the job of asking about Anthropic not storing prompts and replies, and is about to send one identical email to a single address.

The arrangement in question is zero data retention (ZDR), and whom to contact depends on the platform:

- **Claude API:** the Anthropic sales team, at https://claude.com/contact-sales.
- **Claude Platform on AWS:** the company's Anthropic account representative.
- **Claude Models on Google Cloud (Anthropic managed):** also the Anthropic account representative.
- **Claude in Microsoft Foundry:** the guidance titled "Legacy ZDR on Claude in Microsoft Foundry", which also says where ZDR is enabled.

The engineer first notes which platform each team runs on, then directs each request to the matching contact.